The Docfarm plugin in the Claude marketplace, which hosts and shares content built with AI, exposes named tools. Eight of them relate to hosting, uploading, sharing and tracking documents:

```
host_html_content
get_upload_url
finalize_upload
get_doc_url
get_share_link
get_doc_status
get_tracking_snippet
track_html_page
```

These names appear in the tool list on Docfarm's marketplace page, alongside other tools for editing, managing and collaborating on documents.